**Q: What emergency services data can I pull from the Zoom Phone dashboard API?**

Six GET endpoints sit under `/phone/metrics/emergency_services/`, according to the Phone reference in the partner-built Zoom plugin in Anthropic's knowledge-work-plugins repository. The first four list default emergency address users, detectable personal location users, users' permission for location sharing, and nomadic emergency services users. The last two list real-time location, one for IP phones and one for users. Each path suffix is shown here with its operation ID:

```
default_emergency_address/users      listUserDefaultEmergencyAddress
detectable_personal_location/users   listUserDetectablePersonalLocation
location_sharing_permission/users    listUserLocationSharingPermission
nomadic_emergency_services/users     listUserNomadicEmergencyServices
realtime_location/devices            listPhoneRealtimelocation
realtime_location/users              listUserRealtimeLocation
```

In `listPhoneRealtimelocation` the word "location" is lowercase, unlike in `listUserRealtimeLocation`.